A film student wants one continuous, cinematic shot for a short teaser, and the sound matters to him as much as the picture. He is working with Claude and the QuickDesign CLI skill, the `quickdesign` plugin in Anthropic's claude-plugins-community repository.

The skill lists Sora 2 as its model for cinematic single-shot clips driven by audio quality, in lengths of 4, 8 or 12 seconds. The details live in the model card `models/sora2-i2v.md`. One condition applies: Sora 2 is used only when the user explicitly opts in. For UGC, promo and talking-avatar work the skill defaults to Seedance 2.0 R2V, and describing a cinematic mood is not an opt-in. The student has to say so directly, with words such as "use Sora 2", and then plan his teaser around one of those three durations.